**Claude Code asks before a GitHub app install changes a repository**

A confirmation ahead of repository changes was one of the additions in the November 17, 2026 release of Claude Code, version 2.1.327. The prompt comes before the change is made, so the user sees it while the repository is still untouched by that step. The command that received this confirmation is `/install-github-app`.